A founder whose customer-support product makes heavy use of Claude closed a funding round last month. Looking at her growing usage bill, she wonders whether having a venture investor opens up any further help with the cost.

It may. According to the Claude Startups program page, a startup may be eligible to receive up to $100K in additional API credits, claimed through its VC, the venture capital firm backing it. Her next step is therefore to ask her investor, since the claim goes through the VC. Two qualifiers in that statement matter for her planning: "may be eligible" means the credits aren't promised to every funded company, and "up to $100K" is a maximum amount. Claude Startups is Anthropic's program for early-stage founders building on Claude.